**When a reviewer needs a browser, and when the Inspector CLI is enough**

For a CI pipeline or an agent reviewing an MCP tool that comes with a UI widget, the browser has a narrow role: looking at the rendered widget. Anything that can be answered as JSON should be checked with the MCP Inspector's command-line interface instead. Tools with a widget of this kind are known as MCP Apps.